**Troubleshooting group membership calls in the Claude Enterprise Admin API**

These entries cover the membership endpoints under `/v1/organizations/rbac_groups/{rbac_group_id}/members` for Claude Enterprise (claude.ai) groups.

**Adding someone returns 404.** The user does not belong to any organization in your enterprise, and the endpoint accepts existing members only. For a person yet to join, send the group IDs in `rbac_group_ids` when creating their invite with `POST /v1/organizations/invites`.

**Adding someone returns 400.** Two causes are possible: the user is already in the group, or the group is a `scim` group. A `scim` group is provisioned by your identity provider, so make the membership change there.

**Removing someone returns 404 or 400.** A 404 says the user is not in that group. A 400 points to a `scim` group again.

To check the group's origin, retrieve it with `GET /v1/organizations/rbac_groups/{rbac_group_id}`, using a key with the `read:rbac_groups` scope. In the Python SDK:

```python
client = anthropic.Anthropic()

group = client.beta.organization.rbac_groups.retrieve(
    "rbac_group_01UvWxYzAbCdEfGhIjKlMn"
)
print(group.id, group.name, group.source_type)
```

A `source_type` of `"direct"` marks a group created in claude.ai organization settings or through the API, and such groups accept membership changes.

**A member listing seems to stop early.** The list endpoint includes only current members of the enterprise's organizations. A page can therefore hold fewer entries than `limit` even though `has_more` is `true`. Code that treats an underfilled page as the last one can miss people, so decide whether to continue from `has_more`.